Rules in Claude Code are markdown files stored in `.claude/rules/` that give Claude specific constraints or conventions. A rule that is not scoped to any paths, called an unscoped rule, behaves like CLAUDE.md: it always loads at session start and is re-injected on compaction. Anthropic notes that this can waste tokens by loading context even when it isn't relevant to the task at hand.